Before an agent is allowed to fix a repository, the base branch must accept changes only through a pull request, and an active GitHub ruleset has to enforce that. A classic branch protection rule does not satisfy the requirement, and neither does a ruleset in Evaluate mode, so enforcement has to be Active. When `GITHUB_BASE_BRANCH` lacks such a ruleset, the server in Anthropic's Sentry autofix quickstart for Claude Managed Agents exits, printing either "is not protected" or "classic branch protection rule but no ruleset".